A good Claude Cowork prototype prompt does three things. It limits Claude to the team's own materials, so no UI is invented and everything maps to the real component library. It describes what each interaction should do, so clicking actually moves somewhere and users test a flow rather than pictures. It asks for realistic sample content in place of lorem ipsum, so the screens read like the product. Alongside the prompt, giving Cowork the original files directly means tokens and CSS ship into the prototype unchanged.